**I decoded the JWT from a GitHub Actions run after pushing to main. Is there a reference payload I can compare it with while checking my Anthropic rule?**

A push to main, with the audience requested as `https://api.anthropic.com`, decodes to claims like these:

```json
{
  "iss": "https://token.actions.githubusercontent.com",
  "sub": "repo:your-org/your-repo:ref:refs/heads/main",
  "aud": "https://api.anthropic.com",
  "repository": "your-org/your-repo",
  "repository_owner": "your-org",
  "ref": "refs/heads/main",
  "sha": "abc123...",
  "workflow": "CI",
  "actor": "octocat",
  "event_name": "push"
}
```

These claims describe the workflow run, and in Workload Identity Federation your federation rule matches against them to decide whether the run can authenticate to the Claude API. Compare `sub` with the rule's `subject_prefix`, `aud` with its `audience`, and fields such as `repository_owner` or `ref` with whatever the rule lists under `claims`.